**The most capable Claude model on a hard task**

The most capable Claude model is the right choice when it is the only one that clears your accuracy floor, the share of eval cases that a model has to get right before you would ship it. This can happen on a harder task. The floor decides which models count as candidates, and cost per completed task only ranks those candidates, so a cheaper model that misses the floor is not in the running.